**For Claude Managed Agents, I figured the beta header only mattered when creating the agent. Can session calls go without it?**

No. At the beta launch of Claude Managed Agents on April 8, 2026, all endpoints required this beta header:

```
managed-agents-2026-04-01
```

That covered each step done through the API: creating agents, configuring containers and running sessions. A client that attached the header only to agent creation would have missed the requirement on the other calls. Claude Managed Agents is the fully managed harness for running Claude as an autonomous agent. Some later additions used the same header, including memory (beta, April 23, 2026) and multiagent orchestration (beta, May 6, 2026).